**Q: I've written plenty of config files, so I read `allowed-tools` as a permissions grant. If I list `Bash` in a skill for Anthropic's Small Business plugin, the skill gains shell access just in case, correct?**

That reading is mistaken. According to the plugin's skill authoring reference, the `allowed-tools` frontmatter field pre-approves tools and does not grant new ones. A skill should declare only the tools that its steps actually use. For a skill that reads files and fetches pages, this line is enough:

```yaml
allowed-tools: Read, WebFetch
```

The rule on `Bash` is explicit: never add it to a skill that does not run a shell command. A "just in case" entry is therefore ruled out.